# Two Comparisons: Which Skill, and Which User

Student turnover at a law school clinic is handled by a pair of skills in the legal-clinic plugin, part of Anthropic's anthropics/claude-for-legal repository. This page compares the two skills, then the two kinds of people who run the offboarding one.

## `/ramp` and `/semester-handoff`

| | `/ramp` | `/semester-handoff` |
|---|---|---|
| Cohort concerned | The new cohort | The departing cohort |
| Job | Onboarding | Offboarding |

The description of `/semester-handoff` calls it "the mirror of /ramp." In its account, `/ramp` solves half of the turnover problem. The other half is solved by handoff memos that set down what the next student needs to know about every active case.

## Professor and departing student

| | Professor | Individual student |
|---|---|---|
| Purpose | Orchestrate offboarding of the full cohort | Hand off their own cases |
| Occasion | Wrapping up the semester | A mid-semester transition, such as graduation or withdrawal |

Both users invoke the same skill, and two optional arguments adjust what it covers. `--semester=YYYY-term` names the semester and falls back to the current one when omitted. `--case=[case_id]` narrows the run to a single case.

A professor closing out the current term needs neither argument:

```
/semester-handoff
```

A student who is withdrawing partway through the term and wants a memo for one case can supply that case's ID:

```
/semester-handoff --case=[case_id]
```